Update Plugin Marketplace (`POST /v1/organizations/plugin_marketplaces/{marketplace_id}`), part of the Claude API's Plugins API for Claude Enterprise organizations, has a rate limit of 60 requests per minute per organization. The endpoint does not have that allowance to itself. All Plugins API requests that create, change, or delete something count against the same 60 requests per minute, so other write requests from the organization use up the same allowance.